# Briefing: Voyage AI's offerings as presented in the Claude Cookbooks

**Background.** Anthropic has no embedding model of its own and names Voyage AI as its preferred provider of text embeddings, the numeric vectors used for search, recommendations and anomaly detection. The file `third_party/VoyageAI/how_to_create_embeddings.md` in the `anthropics/claude-cookbooks` repository describes what Voyage makes available and how to obtain it.

**AWS availability.** Besides the `voyageai` Python package and the HTTP API, Voyage embeddings can be obtained on AWS Marketplace. That route has two stages: a customer subscribes to the model package and afterward deploys it.

**Announced models.** The guide said Voyage was actively developing more advanced and specialized models. When it was written, four carried the label "coming soon":

- `voyage-finance-2`
- `voyage-law-2`
- `voyage-multilingual-2`
- `voyage-healthcare-2`

These appeared separately from the two models that Voyage recommended for use, `voyage-2` and `voyage-code-2`.

**Custom work.** According to the guide, Voyage is able to fine-tune embeddings for an individual company. Anyone seeking trial access or fine-tuning on their own data is asked to write to contact@voyageai.com.